Entries on the **Test users** list of a Linked billing app (a beta feature of Claude Platform OAuth) are email addresses of Claude accounts. The list names who may link an organization before the app is live. Each entry must match the account's address exactly, with one allowance: letter case doesn't matter. A plus alias counts as a different address, so `name+test@example.com` does not match an account registered as `name@example.com`.